# Questions and answers: the life of an MCP webhook subscription

The answers describe MCP SEP-3415 (Events extension, created 2026-10-05, status Final, a historical record of the accepted design), including its non-normative SDK guidance.

**Who creates the signing secret?** The client SDK does. It generates a `whsec_` secret, registers the secret or its derivation input with the gateway, and then calls `events/subscribe` with `delivery: {url, secret}`.

**What does the server return?** In the GitHub example, a subscription to `pull_request.opened` with `arguments: {repo: "acme/webapp"}` and `delivery: {mode: "webhook", url, secret: "whsec_..."}` returns `{id, refreshBefore, cursor, truncated}`. The server derives the `id`, and it serves for routing.

**What does a delivery look like?** The server POSTs `{eventId, name, timestamp, data, cursor}` with a Standard Webhooks signature. In the example the target is a forward proxy, which buffers events and lets the client collect them over poll or push.

**What does the receiver check?** It finds the secret through `X-MCP-Subscription-Id`, verifies the signature, checks that the timestamp is fresh and routes the event to the right subscription iterator.

**What keeps the subscription alive?** A background loop in the SDK repeats `events/subscribe` before `refreshBefore` and watches `deliveryStatus` for delivery failures. For a no-expiry grant, the loop slows to an occasional health check.

**What if the server loses its subscription state?** When granted TTLs are short, durable storage is not required. The next refresh recreates the subscription, and for event types with a durable upstream the client's persisted cursor fills in what was missed. Servers that grant no-expiry subscriptions would need durable state.

**How does it end?** Calling `sub.cancel()` makes the SDK send `events/unsubscribe`, which cleans up eagerly.